`client.beta.deployments.archive(id)` archives a scheduled deployment in Claude Managed Agents (beta), and the HTTP equivalent is `POST /v1/deployments/{deployment_id}/archive`. Archiving is terminal: the cron schedule stops and the deployment can no longer be modified. Anything meant to be reversible calls for pause, `client.beta.deployments.pause(id)`, instead. In the Python SDK, retiring a deployment for good looks like this:

```python
client.beta.deployments.archive(deployment.id)
```